**I assumed machine-wide app data on Windows goes in ProgramData, so that's where I put our Claude plugins. Also, do permissions on this folder really matter on the Macs?**

Move them. Claude Desktop on 3P reads the organization plugins directory from `C:\Program Files\Claude\org-plugins\`, not `ProgramData`, so that only administrators can create or modify it.

Permissions do matter. When `org-plugins/` exists, Claude Desktop treats it as a source that an admin provisioned, so nobody else should be able to create or change it. On macOS, where the path is `/Library/Application Support/Claude/org-plugins/`, make `root` the owner of the directory, of everything inside it, and of the `Claude` folder above it. Give group and others no write access to any of them.